Two years ago, Lin's team at a bike-rental company wrote an HTTP API for checking which bikes are available at each station. Now support agents want to ask Claude about availability directly. Lin does not want to replace the API; she wants to know how to put Claude in front of what already exists.

Claude Academy has a course for this case, at academy.claude.com/courses/build-an-mcp-server. It shows how to build an MCP server for an existing API, and an API your own team built is the example it gives. MCP stands for Model Context Protocol, an open-source standard, and an MCP server can connect Claude to an API you have access to. Lin's station API fits the description, so she can follow the course and apply its approach to her own endpoints.